**Q: What checks does the xlsx skill in claude-agent-sdk-demos ask Claude to run so formulas don't go wrong?**

Under its formula construction rules for financial models, the `xlsx` skill in Anthropic's Excel demo lists five error-prevention steps:

1. Verify that all cell references are correct.
2. Check ranges for off-by-one errors.
3. Keep formulas consistent across all projection periods.
4. Test with edge cases, with zero values and negative numbers named as examples.
5. Verify that there are no unintended circular references.

The last item targets unintended circularity specifically. These checks accompany the skill's separate requirement that every Excel model be delivered with zero formula errors.